**No content from the API and no Transcript: what remains**

Suppose a Safety Case names a flagged message, the Safety Cases API can't read it, and no Transcript exists for it. The investigation then rests on records that you kept yourself. The same holds when a read comes back with no content. To prepare for these cases, have your application log message IDs.